Sign in with Claude, the beta feature that lets people use a Claude account to sign up for and sign in to a third-party app, has a role requirement for setup. The person configuring it needs the Admin role in a Claude Console organization. One kind of organization is excluded: if it is managed through a cloud provider, it can't create an app.